A team lead running a small web team is tired of tools that refuse to let her drag a ticket straight from "not started" to "finished" without passing through every step between. She wants to know whether Canopy, the JIRA-like project management app specified in `prompts/canopy/BUILD_PLAN.md`, imposes that kind of order.

It does not, by default. The build plan, part of Anthropic's archived riv2025-long-horizon-coding-agent-demo repository built for the AWS re:Invent 2025 demo, states: "By default, any status can transition to any other." The default statuses are To Do, In Progress, In Review and Done. Under that rule an issue can move from To Do directly to Done, skip In Review, or return from Done to In Progress. The repository is no longer maintained and is provided as-is for reference.